A quality technician reruns the write-up for a defect after correcting the quantity found, and worries that the register will now list the same problem twice. The claude-for-manufacturing plugin prevents that through the `record_key` field of its quality register record.

`record_key` is a required string written by `ncr-writeup`. It joins the site and the nonconformance report (NCR) reference in the form `<site>_<ncr_ref>`:

```yaml
record_key: Fairview_NCR-2026-0141
ncr_ref: NCR-2026-0141
site: Fairview
```

That value is the `ArtifactData` document key in `ncrs`, where the rows are stored. A second run on the same NCR produces the same key and overwrites the existing row, so the technician's correction updates the one entry.